**Connecting a Bedrock agent to MCP tools**

Giving an agent MCP tools works differently in the Claude Managed Agents beta on Amazon Bedrock than in the MCP connector setup for the Claude API. You don't point the agent at a server URL; you name an AWS resource by ARN (Amazon Resource Name). That same resource stores the credentials the tools need and decides what each tool is called. The resource is an AgentCore Gateway, which fills the MCP server role on Amazon Bedrock.